**My inventory export misses some plugins, with no errors. The loop ends once a page comes back empty. What's the correct exit condition?**

Stop only when `next_page` is `null`. In the Claude Enterprise Plugins API, List plugins can return fewer than `limit` rows, or no rows at all, while `next_page` is still set, so your loop is quitting early.

Pass each response's `next_page` value as the `page` parameter of the next request:

```
GET /v1/organizations/plugins?limit=100
GET /v1/organizations/plugins?limit=100&page=<next_page from the previous response>
```

The value is an opaque cursor, a string that only the server interprets. Send it back unchanged, and never parse it, edit it, or build one yourself.